**Zoom Contact Center on iOS: setup sequence? And what handles getting back into a video session?**

Video reconnect goes through the rejoin handler path. The contact-center skill of the partner-built Zoom plugin for Claude (anthropics/knowledge-work-plugins repository) keeps a samples validation summary, checked against references including `ios-zccsdk-5.2.0.zip`, and it confirms this native iOS lifecycle for the Zoom Contact Center SDK:

- Set `ZoomCCInterface.sharedInstance().context`.
- Initialize the service with an item.
- Present the interface with `fetchUI`.
- Forward the app's lifecycle callbacks to the SDK.
- Use the rejoin handler path when video has to reconnect.

Forwarding lifecycle callbacks is listed as its own step, separate from setting the context and initializing the service.